A workshop instructor dreads asking twenty attendees to copy identifiers from a terminal into config files before their spreadsheet chat works. The assistant-ui × Claude Managed Agents quickstart (anthropics/claude-quickstarts) has no such step. Provisioning is one command, which needs the `ant` CLI at 1.30 or later:

```bash
ant apply agents environments
```

It creates two resources. One is a cloud environment with pandas preinstalled. The other is an agent configured with opus, a spreadsheet-analyst prompt, the `show_chart` custom tool, and bash set to `always_ask`; in the app, each shell command is approved inline before it runs.

The command writes both IDs to `claude-lock.json`, and the app reads them from that file. Attendees have nothing to paste.